**How Claude reaches databases, files and other systems**

Project management software, databases and files sit outside what Claude can check by itself. On the Claude API, access to such external data and actions works through a division of labor. The developer writes a function and tells Claude about it. Choosing the moment to use that function is left to Claude, while running it stays with the developer's own code, which then returns the output. A function exposed in this way is called a tool, and the pattern is called tool use.